**Q: What infrastructure sits behind a Replit Agent 4 session? Hosting, databases, analytics?**

Every session of Agent 4, Replit's Claude-powered software-building agent, is backed by Google Cloud's Agent Platform stack. Anthropic's Replit case study lists four pieces. Deployment to Cloud Run is instant. Cloud SQL databases are provisioned automatically. BigQuery integration provides analytics. Global delivery goes through Google's CDN, its content delivery network. The case study adds that the platform's security infrastructure lets Agent 4 handle sensitive codebases and credentials for enterprise customers.